A university lecturer is sending her students to take part in a real open-source project for a semester, and she wants to tell them how they should act before anyone posts a comment. She has picked the Anthropic SDK for Rust, kept in the anthropics/anthropic-sdk-rust repository on GitHub.

Its Code of Conduct gives her five expected behaviors to hand out:

1. Use welcoming and inclusive language.
2. Respect differing viewpoints and experiences.
3. Accept constructive criticism gracefully.
4. Focus on what is best for the community and the project.
5. Show empathy toward other community members.

For her students, the third item matters when someone points out a flaw in their code, and the second matters when another participant prefers a different design. These behaviors support the project's stated commitment to a welcoming and respectful environment for everyone who participates.